Dev is one of two engineers at a small note-taking startup. He has put off testing automatic sign-in for his Claude connector because he thinks he must first set up single sign-on, verify a domain, and run an identity provider.

None of that is needed for the first round. Enterprise Managed Auth accepts identity assertions, signed JWTs that name the user, from two kinds of issuer: the customer's identity provider or Claude. Claude-issued assertions are the kind to test first, because the test organization needs no SSO, verified domain, or identity provider.

Dev still needs a Claude organization on a Team or Enterprise plan and an Owner or Primary Owner sign-in. In the connector's auto-connect setup he chooses **Claude-issued** under **Identity source**. Identity provider-issued assertions come afterward, from an organization that signs in to Claude through Okta.